**Q: I spotted an Apollo plugin in the anthropics/knowledge-work-plugins repo. What is it, and did Anthropic build it?**

The Apollo plugin for Claude Code and Cowork sits in the `partner-built` folder of the anthropics/knowledge-work-plugins repository on GitHub. It lets you prospect for leads, enrich them, and load outreach sequences using Apollo.io. The plugin is powered by the Apollo MCP Server, which is the component that connects Claude to Apollo.

On who made what, the plugin's README splits the credit: the MCP server is by Apollo.io, and the plugin specification is by Anthropic. The Apollo plugin is released under the MIT license.